**A filter list that grew too long for one call**

A developer's reporting script pulls activity for several hundred members at once from the Claude for Government Compliance API, passing every member in the `actor_ids[]` query parameter. The call now fails with status `414`.

Release 2026.11.06.1 made a breaking change to the gateway API: it began answering `414` to any request whose URL is over 8 KiB or whose query string has more than 256 parameters. Either condition alone is enough. A longer `actor_ids[]` list has to be split across requests, so the developer breaks it into batches that stay within both limits, leaving room for the other parameters in the query string, and merges the results.

The same release added another breaking size limit: Admin Console requests other than plugin uploads were limited to 1 MiB.